**Q: Our Agent Skill has the whole table schema inline, and more tables may be coming. Do I have to restructure it myself?**

You can delegate that. Improving information architecture, meaning how the content of the Agent Skill is organized, is a step to hand to Claude A, the Claude instance that helps you write and refine the Skill. Ask it to organize the content more effectively, and say what you want moved and why:

```text
Organize this so the table schema is in a separate reference file. We might add more tables later.
```

The schema then lives outside `SKILL.md` in its own file, and Claude reads such additional files only as needed. After reorganizing, test with a fresh instance that has the Skill loaded (Claude B) and check that it finds the right information.